A sales enablement manager rolled out a proposal-writing skill in Claude and wants to see which reps switched it on and who later turned it off. Her survey got four replies.

The Compliance API activity feed has two types for this. `claude_skill_enabled` is recorded when a user enables a skill for their account, and `claude_skill_disabled` when a user disables one for their account.

```
GET /v1/compliance/activities?activity_types[]=claude_skill_enabled&activity_types[]=claude_skill_disabled
```

Each record has `actor` and `created_at`, plus optional, nullable `skill_id` and `skill_name` fields that she can match to her skill. These two types have no `scope`, `owner_user_id` or `skill_version` field, so they won't tell her who owns the skill or which version a rep had. If the skill works as a plugin, she needs `claude_plugin_enabled` and `claude_plugin_disabled`, which are recorded instead.